**The execute_js action (browser-use-demo)**

`execute_js` is an action that was added on 12/19/25 to the browser tool of the browser-use-demo quickstart in the anthropics/claude-quickstarts repository. It executes JavaScript code in the page context, using Playwright's `page.evaluate()` API, and returns the result of the last expression. The action is implemented in `browser_use_demo/tools/browser.py` and arrived on the same date as the tool's `hover` action.